**Which Plugin version members get after an upload**

Whether an organization's members receive a freshly uploaded Plugin version depends on pinning. With no pin on the Plugin's served version, meaning the version delivered to members, the upload becomes what members are served. Where the served version has been pinned, the version is added without replacing it. This behavior applies to organization-owned Plugins in the Claude API and comes from the following request:

```
POST /v1/organizations/plugins/{plugin_id}/versions
```

The operation's name is Create Plugin Version.